**FAQ: Getting the Top-End Claude Model With or Without Mythos Access**

**My manager asked for "the most capable model". Which ID goes in the request?**
Use `claude-fable-5-2`, which is Claude Fable 5.2. The phrases "most capable model" and "most powerful" both lead there on the Claude API, as do the names "fable" and "fable 5.2".

**Can anyone call Claude Mythos 5.2?**
No. The ID `claude-mythos-5-2`, which is what "mythos" and "mythos 5.2" refer to, is open to verified organizations only.

**We are not a verified organization. What do we use?**
Claude Fable 5.2 takes its place, so set the model to `claude-fable-5-2`.

**A slide deck mentions "Mythos Preview". Is that the one to ask for?**
Claude Mythos Preview, `claude-mythos-preview`, is deprecated, with its retirement date still to be announced. Its successor is Claude Mythos 5.2, so a request for "mythos preview" resolves to `claude-mythos-5-2`. The verification limit on that ID applies here too.

**An old prototype calls `claude-fable-5`. Has it stopped working?**
Claude Fable 5 is an older version that is still served, and so is Claude Mythos 5 (`claude-mythos-5`). A person who asks for "fable 5" or "mythos 5" by name gets those IDs.

**Should a new project copy the ID from that prototype?**
It should start on `claude-fable-5-2`, which is preferred for new work over both `claude-fable-5` and `claude-mythos-5`.